**Which effort level wins when a Claude Code skill runs**

A skill can replace the session's effort level for what remains of the current turn. It cannot replace a level set through the `CLAUDE_CODE_EFFORT_LEVEL` environment variable. The skill states its level in the `effort` field of the `SKILL.md` frontmatter, choosing among `low`, `medium`, `high`, `xhigh` and `max`. The model determines which of those five are on offer. Adding `context: fork` changes the target, so that the level applies to the forked subagent running the skill.

```yaml
---
context: fork
effort: low
---
```